A support team's Slack channel has passed review, while a dozen other public channels haven't. Any member could still invite Claude into those twelve. To confine Claude to the reviewed channel, turn it on there first and then make "off" the default, so that an invitation elsewhere leaves Claude off. This is the Claude Tag pattern for approved channels. It combines requests to the Claude Tag API (in beta, for Claude Enterprise organizations only) with changes that an organization owner makes in claude.ai.